`claude --continue` and the Claude Code session picker both leave out three kinds of session: those created with the non-interactive `claude -p`, those created with the Agent SDK, and those whose first prompt was a `/loop` command. A `-p` or SDK session can still be resumed by passing its session ID:

```
claude --resume <session-id>
```

When you run `claude -p --continue`, Claude Code includes `-p`, SDK, and `/loop` sessions.